# Exercises with solutions: the cost endpoint in the Python SDK

Each exercise uses the Usage and Cost Analytics API, which is in beta. The SDK sends the beta header automatically. Assume `client = anthropic.Anthropic()`.

**Exercise 1.** Fetch cost per day for September 1 through 7, 2026, by workspace, model, service tier, context window and inference geo, and split it further by cost type and token type.

*Solution.* All seven dimensions go in `group_by`. The date comes from `row.starting_at`, dimensions from `row.group` and the figure from `row.cost.amount`.

```python
rows = client.beta.organization.analytics.cost.list(
    starting_at="2026-09-01T00:00:00Z",
    ending_at="2026-09-08T00:00:00Z",
    time_bucket_width="1d",
    group_by=["workspace_id", "model", "service_tier", "context_window",
              "inference_geo", "cost_type", "token_type"],
    limit=1000,
)
for row in rows:
    print(row.starting_at, row.group.model, row.group.token_type, row.cost.amount)
```

**Exercise 2.** A Claude Enterprise script calls the legacy `client.beta.organization.analytics.user_cost_report.list(...)` for September 2026 and prints `row.actor.user_id` and `row.amount`. Rewrite it for the cost endpoint and add the product.

*Solution.* The actor is now at `row.group.actor` and the amount at `row.cost.amount`. Confirm that the actor isn't `None` and has type `"user_actor"` before reading `user_id`.

```python
rows = client.beta.organization.analytics.cost.list(
    starting_at="2026-09-01T00:00:00Z",
    ending_at="2026-10-01T00:00:00Z",
    actor_types=["user_actor"],
    group_by=["actor", "product"],
    limit=100,
)
for row in rows:
    actor = row.group.actor
    if actor is not None and actor.type == "user_actor":
        print(actor.user_id, row.group.product, row.cost.amount)
```

**Exercise 3.** A cost request filters on a single `models[]` name that contains a typo. Compare the outcome on the legacy Claude Enterprise usage and cost reports with the outcome on this API.

*Solution.* The legacy reports respond with a 400 error. The Usage and Cost Analytics API lets the unrecognized name match nothing, so an empty result is a cue to check the spelling before concluding that the model had no cost.